Photographers who subscribe to an online critique service all reach Claude through one C# backend, and the developer wants each request linked to the subscriber who sent it. So far the code prepends a member number to the prompt text.

User profiles on the Claude API offer a dedicated request property for this link. With the C# SDK the work takes two steps. First, `client.UserProfiles.Create(...)` creates the profile and returns its id. Second, that id is assigned to `UserProfileID` on `MessageCreateParams`:

```csharp
var message = await client.Messages.Create(new MessageCreateParams
{
    Model = "claude-opus-5-6",
    MaxTokens = 1024,
    UserProfileID = profileId,   // id returned by client.UserProfiles.Create(...)
    Messages = [ new UserMessageParam { Content = "Critique my framing notes." } ],
});
```

The feature is non-beta, so the ordinary `client.Messages.*` path applies. For subscribers who already have a profile, `client.UserProfiles.Retrieve(id)` reads a single one and `client.UserProfiles.List()` lists them.